**Q: Charts in Claude Code: what draws them?**

That job belongs to `easel`, a mod built into Claude Code. A mod is a Claude Code plugin whose behaviour lives in a hooks module, and `easel` is one of seven that ship inside the product.

It draws charts in the transcript in two ways. It gives Claude a chart tool, and it adds charts automatically under MCP results that are metrics over time. The code for `easel` is published in the `mods/easel` folder of the anthropics/claude-code repository.